**A conversation between two admins about two Refresh messages**

Lena and Omar both manage their company's linked cloud accounts in the Verification Portal, where an AWS account, Google Cloud project, or Azure subscription is linked. Each of them had clicked **Refresh** on an account that morning, and in both cases no Claude Platform organization was linked.

**Omar:** Mine says “No Claude Platform organization was found for this account”. I set that organization up just before I clicked.

**Lena:** Then give it a few minutes and click **Refresh** again. A brand-new organization may not be found right away. That advice depends on the organization being recent, though. It isn't the stated fix for one that was created long ago.

**Omar:** Can't you do the same with yours?

**Lena:** My message is different: “The Claude Platform organization on this account is already managed under another Verification Portal profile”. The remedy for that one isn't another **Refresh**. I have two options, and the first is to sign in as an admin of that Claude Platform organization.

**Omar:** You aren't an admin there, are you?

**Lena:** No, so I'll take the second option and contact Anthropic support, which is the alternative to the admin sign-in.

**Omar:** So the symptom is the same, an organization that **Refresh** didn't link, but the wording decides the next step.

**Lena:** Right. “Not found” with a recently created organization means a short wait and a second click. “Already managed” means an admin of that organization or Anthropic support.